Dmitri works on two branches at once, using a git worktree for the second one. His personal rule `Edit(/src/**)` is saved in `.claude/settings.local.json` at the repository root, and he was about to write an extra rule for the worktree, assuming the existing one pointed only at the main checkout's `src` folder.

He doesn't need it. Claude Code anchors rules from local settings at the session's primary working directory, not at the repository root where it stores the file. When Dmitri starts a session at the repository root, those two directories are the same, so the difference is invisible. In a worktree session, the shared rule matches that worktree's own `src/` directory:

```json
{
  "permissions": {
    "allow": ["Edit(/src/**)"]
  }
}
```